**Google Cloud, self-hosted environment, agent memory: supported?**

No. On Claude Models on Google Cloud (Anthropic managed), memory stores aren't supported for Claude Managed Agents sessions on self-hosted environments.

A memory store is persistent memory that an agent uses across sessions, which otherwise begin with a fresh context by default. The platform does offer memory stores in beta through the Managed Agents API, and calls to a store there need the `agent-memory-2026-07-22` beta header. What's excluded is the combination with a self-hosted environment. Moving to Claude Platform on AWS wouldn't get around it, because sessions on self-hosted environments there can't attach memory stores either.